**Example SOC 2 prompt for Claude Cowork**

A Claude Cowork prompt for SOC 2 audit preparation in the Claude desktop app can make three requests:

- Rename files with clear titles showing document type, effective date, and the control area they cover.
- Group the files by control category (Access Control, Change Management, Incident Response, etc.).
- Flag control areas that seem to have gaps in documentation.

The prompt also states the audit scope, such as security, availability, and confidentiality, and the audit period, such as January through December 2024.